Oliver does operations work for a six-person accounting practice. Before the owner acts on a ranked list of prospects, he wants to see how the scores are weighted, which odd cases are handled, and what a finished result looks like.

The lead-triage skill in Anthropic's Small Business plugin (GitHub repository anthropics/knowledge-work-plugins) keeps that detail in three reference files:

- `reference/hubspot-scoring.md` holds HubSpot field names, scoring weights, and ICP (ideal customer profile) defaults.
- `reference/gotchas.md` covers edge cases: stale data, zero leads, pipeline disambiguation, and customer contamination.
- `reference/examples/happy-path-triage.md` is a worked output for a 7-lead list with a draft and a slot proposal.

Oliver's three questions line up with the files in order. The skill's workflow points Claude to the scoring file both for the list of fields to fetch from HubSpot and for the four-dimension scoring model.